Initializing Claude Code in a subdirectory, rather than at the repo root, is a practice Anthropic recommends for large codebases in its May 14, 2026 article. Anthropic says Claude works best when scoped to the part of the code that is actually relevant to the task. In monorepos this can feel counterintuitive, because tooling often assumes root access. Root-level context is still preserved: Claude Code automatically walks up the directory tree and loads every CLAUDE.md context file it finds on the way.